**`CLAUDE_CODE_SUBPROCESS_ENV_SCRUB` overrides `permissions.defaultMode`**

`CLAUDE_CODE_SUBPROCESS_ENV_SCRUB` is an environment variable that affects permission settings in Claude Code: while it is set, the `permissions.defaultMode` setting is ignored. Claude Code reports the conflict with one of these messages:

```text
defaultMode ignored · CLAUDE_CODE_SUBPROCESS_ENV_SCRUB set
permissions.defaultMode doesn't apply while CLAUDE_CODE_SUBPROCESS_ENV_SCRUB is set
```

The condition is tied to the variable, so the setting is ignored for as long as the variable remains set.